The new tunnel's ID and domain have to reach your Docker Compose files when you keep `.env` after a Claude Enterprise MCP tunnel compromise. Wait for the Owner to create the tunnel, then, before the install, edit `TUNNEL_ID` and `TUNNEL_DOMAIN`. Skip the standard directory preparation commands and run `sudo install -d -m 0700 -o 65532 -g 65532 data` in the directory. A tunnel that showed "This is a beta tunnel" needs a new directory and can't follow this path.